**Five geometry paths in rfq-to-quote, compared**

The design step (step 7) of the rfq-to-quote skill in the Claude for Manufacturing plugin treats each quote line according to its geometry path, a label for the material available to model the part from.

| Path | Input | What step 7 does | Limit |
|---|---|---|---|
| `C2` | Drawing | Builds the model from the drawing in a new document | The normal case |
| `B` | Drawing plus a different prior part's model | Opens the prior model, applies the drawing's changes, saves as a new document | Prior model is never overwritten; falls back to C2 when it is unavailable or the changes are not its parameters |
| `A` | Text only | Builds from the text with the same calls as C2, every dimension `from_text` | ROM (rough order of magnitude) only, never a firm quote |
| `C1` | STEP file, no drawing | Imports the STEP and reads it, generating nothing | STEP import through the connector is unverified |
| `none` | Repeat part | Builds nothing | Priced from its routing or actuals after Gate 3, or a question goes back |

The label comes from `geometry_path` on the intake form line. When the form lacks that field, Claude is told to classify from `source_documents` and say so. A line is reclassified, with the reason recorded, when the step finds something intake could not see. An estimator who names a different part's model on file as the starting point turns a C2 line into a B line; an earlier revision of the same part never does.

Some rules are common to all five paths. Tolerances are read and never inferred: a general-note tolerance applied to a feature cites the note, and a tolerance nobody stated goes on `unreadables`. Every path passes an integrity check before and after its CAD step, and every path stops at Gate 3, the estimator's review.